**Q: So I've got `client = Anthropic()` in a Python notebook and want to play with context editing, which I gather is still experimental. Do I need a special client object for that?**

The same client is enough. In the Claude Python SDK, beta calls live under the `client.beta` namespace. Call `client.beta.messages.create(...)` and give it a `betas` list that holds the context editing beta's name, `context-management-2025-06-27`:

```python
client = Anthropic()

response = client.beta.messages.create(
    model="claude-opus-5-6",
    max_tokens=1024,
    messages=[{"role": "user", "content": "Hello, Claude"}],
    betas=["context-management-2025-06-27"],
)

print(response.content)
```

You don't write any header code, because the SDK turns that list into the `anthropic-beta` header. Keep in mind that, like any beta, it may see breaking changes with notice, be deprecated or removed, have different rate limits or pricing, or be unavailable in some regions.